**Troubleshooting: Users Cannot Reach or Run Claude Cowork**

Claude Cowork is the Claude product that executes multi-step knowledge work on a user's behalf. These entries cover access and connection problems.

**A user has no access to Cowork at all.**
Check the subscription first. Cowork comes with paid Claude plans, which are Pro, Max, Ultra, Team, and Enterprise.

**Nobody in an Enterprise organization sees Cowork on the web or in the Claude mobile app.**
Web and mobile access follows organization settings. On Enterprise plans the relevant setting is "Cowork in the cloud," and its default state is off. Ask an Owner to turn it on. The unified Claude experience, which joins Chat and Cowork, is a separate route that does not need this setting.

**Cowork in the cloud is on, but only some Enterprise users have web and mobile access.**
Compare the roles of the two sets of users. The setting covers people on a built-in role. Anyone on a custom role must also have the Cowork in the cloud capability.

**Cowork fails on deployed machines.**
Look at endpoints and the network, because they are the most common cause of Cowork deployment problems. Confirm three things:

- The required domains are allowlisted.
- Machines meet the minimum OS versions.
- Proxy and firewall rules permit Claude Cowork traffic.

**A user wants to work offline.**
Cowork needs an active internet connection from the start of a session to its end.